`code_execution_20250825` is the Claude API code execution tool version that supports Bash commands and file operations, and it behaves the same way on every supported model. `code_execution_20260120` extends it with REPL state persistence and programmatic tool calling, in which code running in the sandbox calls the request's other tools. Use `code_execution_20260120` or later when either addition is needed. Claude Haiku 4.5 is an exception: it accepts the newer type, but those two additions aren't available on it.